**Q: Writing an event handler for dynamic workflows in Claude Managed Agents, half in Python and half in TypeScript. Will the config type have different names in each language?**

No, the name is shared. `BetaManagedAgentsMultiagent20261001Params` describes the `multiagent_20261001` block in both the Python and TypeScript SDKs. That block is the agent's `multiagent` setting, where dynamic workflows (agent-written runs that spread work over many agents) are enabled. Your handler is covered as well, since every `workflow_run.*` event has an SDK type.

All of these ship in the SDK release that adds dynamic workflows to the Managed Agents beta. On the Python side, that means 1.13.0 or later. Build on the SDK's types in both codebases, and if one of them can't find the types, upgrade its SDK.